Diagnoses, treatment recommendations, and medical advice belong to a physician, who should be consulted for every medical decision. A patient can still use Claude to understand their care and take charge of it, for example by asking, "What questions should I ask my doctor at my next visit?" That supporting role, rather than replacing a doctor, is the purpose of Claude's HealthEx connector for health records, which US users on Pro, Max, and Ultra plans can enable.